`user` and `assistant` are the turn roles in the Claude Messages API, and their ordering rules were loosened on October 8, 2024. Two requirements went away. The first input message no longer had to be a `user` message. Consecutive `user` messages, or consecutive `assistant` messages, were combined into a single message where they had previously caused an error.